Hassan's trace viewer has a small script that glues together scheme, host, and path so that engineers can read the complete address of each request to Claude. It forgets the port on his staging setup.

The Anthropic SDK's OpenTelemetry request spans include the assembled address in the string attribute `url.full`. It is made of `url.scheme`, `server.address` (the host of the client's base URL), the port when the base URL has one, `url.path`, and `url.query`. The query part has only the parameters that the endpoint defines.

Hassan can display `url.full` directly, with one exception to handle. In metadata-only mode, `url.full` is absent whenever that mode leaves out `url.query`, which happens when the query has a sensitive parameter, such as `email`. His viewer therefore needs a fallback for spans without the attribute, such as showing `server.address` instead.